When a competition problem asks only for a number, as AIME problems do, agreement among several differently directed attempts can stand in for a checked proof. Between 5 and 7 solvers attack the problem by varied approaches, and the answer given by a majority is taken. Should the vote fail to yield a majority, the two leading candidates are tested by substitution. This is the numeric-answer procedure of the math-olympiad skill from Anthropic's claude-plugins-official repository, which sets aside its proof machinery for such problems.